**I put my private notes in AGENTS.local.md, figuring it works like CLAUDE.local.md. Claude Code seems to ignore it. Does AGENTS.md get only partial support?**

Claude Code doesn't read `AGENTS.local.md` at all. It also skips `AGENTS.override.md` and everything under a `.agents/` directory.

For the `AGENTS.md` files that it does read (v2.1.277 or later), several familiar behaviors carry over. An `@path` import, which pulls in another file, is expanded. Patterns in the `claudeMdExcludes` setting, which skips instruction files by path or glob, apply to them. Subagents that start without project instructions start without these `AGENTS.md` files too.

Before you move the notes to `CLAUDE.local.md`, note that by default this file stops Claude from reading `AGENTS.md`. Setting **Project instructions** to `claude-md-and-agents-md` keeps both.